A claim that a change saves some number of seconds in a Claude API application reads as a measured result, so it must be backed by real timing. Often a developer has only read the code and needs to convey how much a proposed change might help. In that case the expected effect is expressed relatively, with the change sized as largest, medium or small.